An event coordinator named Aiko is comparing two outdoor venues, one in Chicago and one in Lisbon. She asks Claude on the web about each and notices that one forecast comes back in Fahrenheit and the other in Celsius. She suspects a glitch.

Nothing is wrong. Claude's weather display picks the unit automatically from the location being asked about: Fahrenheit for places in the US, Celsius for everywhere else. Chicago therefore appears in Fahrenheit and Lisbon in Celsius, and she should keep that in mind when placing the two numbers side by side.

Her client also wants to know where the forecast comes from. Weather in Claude is powered by Google Maps. The weather widget requires web search to be enabled, and its visual form appears on web and desktop, with Claude for iOS and Android giving weather as text.